**We spin up a fresh Slack channel for every incident, and someone always forgets to add Claude. Can it join by itself?**

It can. In Claude Tag on-call setup at `claude.ai/oncall` (Team and Enterprise plans), set a channel-name prefix such as `incident-`. Claude then joins a public Slack channel automatically when it's created with a matching name, or when an existing one is renamed to match. A channel opened mid-incident gets Claude without anyone adding it.

There are two exceptions. A prefix never adds Claude to a private channel, and it never adds Claude to a channel shared with another organization. For a private incident channel, type `/invite @Claude` in that channel in Slack.